Employee onboarding and customer service resolution are examples of the complex, multi-step workflows that more than half of businesses were already handling with AI agents. Trusted, secure AI technology is essential for putting such workflows into production, because they often involve access to internal systems, proprietary business logic and sensitive customer data. The survey result and the point about security both come from the 2026 State of AI Agents Report.